**How do I find out which resources the `ant` CLI supports?**

*Just installed it and I'm a bit lost. Is there a list of the things I can work with, ideally right in the terminal?*

Yes, the top-level help prints that list locally:

```bash
ant --help
```

It shows the Claude API resources that the `ant` CLI exposes. Commands follow a `resource action` pattern, such as `ant models list`, and resources in beta (including agents, sessions, deployments and environments) sit under the `beta:` prefix. Every resource the CLI exposes is also documented in the API reference, which covers endpoint-specific parameters, request fields and response schemas.